A plugin that must reach a database, an API or a SaaS tool calls for an MCP server. Domain knowledge loaded on demand, or an action that the user starts, points to a skill. Autonomous work over several steps points to an agent, which is uncommon, and automatic behavior on an event (policy enforcement, context loading, validation of operations) points to a hook, which is rare. Claude is given this mapping in Phase 2, Component Planning, of the create-cowork-plugin skill from Anthropic's knowledge-work-plugins repository.